**Where to fix a policy file that Claude Approvals refuses**

The place to make a fix depends on which copy Claude Approvals, the approval check on GitHub pull requests, refuses. An organization's policy file named in the check's summary gets corrected in the config repository. A fault in the pull request's own copy gets corrected within that pull request, using the messages listed under **Policy files in this change** in the summary. The check title for that second case is **This change breaks a policy file**.